**Q: To get past impact assessment in the scientific-problem-selection workflow, my project has to score well on both axes, doesn't it?**

No, one axis is enough. In the complete workflow (Skill 9) of the scientific-problem-selection skill, part of the Bio-Research plugin in Anthropic's knowledge-work-plugins repository, Phase 4 (Impact Assessment) has you select an optimization function and score the project on both of its axes. The checkpoint at the end of the phase then asks, "Do you score MEDIUM-HIGH on at least one axis?" Only if neither axis reaches that level do you return to Skill 1, the ideation skill, to find a higher-impact angle.